A junior associate reads a payroll vendor's subscription agreement twice and finds nothing at all about AI or model training. He is tempted to write "no issues" and move on. The saas-msa-review skill in Anthropic's claude-for-legal commercial-legal plugin treats that silence as a finding.

The skill works through seven AI/ML dimensions: explicit grant, implicit grant via policy, anonymization standard, competitive contamination, opt-out scope and durability, output ownership, and downstream regulatory chain. Claude is told to match each to a position in the practice profile's `## AI/ML training rights` section, which should hold positions for all of them. If the agreement is silent on all seven, the skill supplies this wording: "The agreement is silent on AI/ML training rights — request an explicit prohibition or a defined carve-out tied to each of the seven dimensions above."